`base64.b64encode` is the Python function that prepares a local PDF for the Claude API. It takes the file's raw bytes, so the PDF is opened in binary mode (`"rb"`), and it returns encoded bytes, which `.decode("utf-8")` turns into an ordinary string:

```python
import base64

with open("file.pdf", "rb") as pdf_file:
    base64_string = base64.b64encode(pdf_file.read()).decode("utf-8")
```

The resulting `base64_string` is what goes into the `data` field of a `document` content block's `source` when the PDF is sent to Claude in a Messages API request.